**`use` statements for console tracing in PHP**

The `use` block for a console OpenTelemetry setup with the Anthropic PHP SDK has six lines. `Anthropic\Client` is the Claude API client. `TraceContextPropagator` is the only one under the `OpenTelemetry\API` namespace. The remaining four live under `OpenTelemetry\SDK`: `Sdk` registers the configuration, `ConsoleSpanExporterFactory` creates the console exporter, `SimpleSpanProcessor` wraps that exporter, and `TracerProvider` receives the processor.

```php
use Anthropic\Client;
use OpenTelemetry\API\Trace\Propagation\TraceContextPropagator;
use OpenTelemetry\SDK\Sdk;
use OpenTelemetry\SDK\Trace\SpanExporter\ConsoleSpanExporterFactory;
use OpenTelemetry\SDK\Trace\SpanProcessor\SimpleSpanProcessor;
use OpenTelemetry\SDK\Trace\TracerProvider;
```